**A refusal gave me a fallback credit token. Should I attach it to my retry, which also has `fallbacks` set?**

Not in that combination. The Claude API doesn't accept a fallback credit token in the same request as the `fallbacks` field, so a retry carries one or the other.

Receiving the token on a `fallbacks` request is normal, though. Both server-side fallback betas, `server-side-fallback-2026-07-01` and `server-side-fallback-2026-06-01`, double as fallback credit betas. As a result, a refusal under either header includes the token fields and can return a token. If you plan to send that token, leave `fallbacks` out of the request that carries it.